**Q: Which saves more in a coding session, a cached token or a turn that never happens?**

The eliminated turn. Anthropic said that a reduced turn is even more cost efficient than a cached token, which is context reread from cache at a lower price. How often Claude Opus 5.5 removes turns depends on the work. According to Anthropic, longer and harder tasks give Opus 5.5 more potential to avoid burning tokens on the wrong approach. Simple, short, mechanical tasks take the same number of turns, so that particular saving doesn't appear for them.